**Q: Where's the bug report button in the Claude Code extension for VS Code? I've looked through the chat panel and can't spot one.**

It sits inside the command menu, the list that opens from the prompt box where you type messages to Claude. Click `/` in the prompt box, then click **Report a problem** in the menu that appears. This route requires Claude Code v2.1.229 or later, so update if you run an older version. One exception explains a missing entry on a current version: when your organization's policy turns product feedback off, **Report a problem** isn't listed in the command menu at all.